A DevOps engineer is deciding whether to ship a tested program with her Claude Code plugin's skill, and she wants to know what she gains and whether Claude will ever have to look inside it. The skill-development skill in Anthropic's plugin-dev toolkit addresses both points for executable code kept in a skill's `scripts/` directory.

It lists three benefits: scripts are token efficient, they are deterministic, and they may be executed without loading into context, meaning that their text need not be read into the context window in order to run.

The guidance attaches a caveat. Scripts may still need to be read by Claude for patching or for environment-specific adjustments. The engineer should not assume that her script always stays out of context, since a fix or a difference in the environment where it runs can require Claude to read it.